An aquarium-care chatbot on Claude Haiku 5.5 has a test script meant to trigger a stale-reasoning failure. It loads a saved chat, swaps the system prompt, and resends it to the Claude API. The call succeeds and reports nothing at all.

The script sends the beta header `thinking-binding-controls-2026-08-01` with `prefix_mismatch_behavior` unset, so the response includes `input_transformations`. A 200 response with that array empty means no thinking block failed the prefix check, the comparison of `system`, `tools` and earlier messages with what came before each block originally. The test shows nothing about how the request would be treated on a failure.

The thing to check is the saved chat: it has to hold a thinking block from Claude Haiku 5.5, the model under test. With a failing block present, the response is either a 400 error saying `bound to a different conversation` or a 200 with `thinking_mismatch_allowed` entries.